A furniture retailer runs its shopping assistant on the Claude API directly and wants the charges to land on its Google Cloud bill. The lead developer spends an afternoon hunting for a switch that attaches the current Anthropic organization to a Google Cloud project.

No conversion exists. Claude Models on Google Cloud (Anthropic managed) is the offering that fits, because Anthropic runs the API while Google Cloud handles access and billing. But an Anthropic organization you already have, even one used directly with the Claude API, can't be turned into an organization for it.

The retailer should treat the move as a cutover and create the new organization first. Account setup begins by subscribing to the listing in Google Cloud Marketplace, enabling `claude.googleapis.com` and `anthropic-managed-claude.cloudpartnerservices.goog` on the project, and clicking **Activate** on the Claude page in the Google Cloud console.